Computer use and browser use with Claude can be combined with other tools, and each added tool brings its own token cost. Next to computer use, the bash and text editor tools are billed for their own tokens. Next to browser use, the same holds for the computer use tool, the bash tool, the text editor tool and any tools you define yourself.